# Troubleshooting: the first Claude Tag API request fails

**Applies to:** the Claude Tag API, which is in beta for organizations on a Claude Enterprise plan. Its bundle endpoints start with `https://api.anthropic.com/v1/organizations/claude_tag`. A bundle holds credentials, domain entries and instructions for Claude, and can be attached to a Slack channel or workspace.

**First step.** Look for `error.details.error_code` in the response. Some errors name their cause there, and others have no code at all. This request lists bundles and includes every header:

```bash
curl "https://api.anthropic.com/v1/organizations/claude_tag/bundles" \
  -H "x-api-key: $ANTHROPIC_API_KEY" \
  -H "anthropic-version: 2026-10-21" \
  -H "anthropic-beta: experimental-claude-tag-2026-10-21"
```

**Symptom: `404` and no code.** Two things need checking. One is the IDs in the request, such as the bundle ID. The other is the `anthropic-beta` header: when it is absent, every Claude Tag API endpoint answers `404`, even for IDs that are correct.

**Symptom: `api_key_scope_missing`.** The key doesn't have the scope for the request's HTTP method.

| Method | Scope |
| :- | :- |
| `GET` | `read:claude_tag` |
| `POST`, `DELETE` | `write:claude_tag` |

Switch to a key that has the right scope. Only the organization's primary owner can create a key, in **Organization settings > API**. Limit who holds a key with `write:claude_tag`, because it can change credentials and network access that people added in claude.ai.

**Symptom: headers, IDs and scopes are right, but a change still isn't possible.** Not every organization can make all bundle changes through the API. Organizations that use customer-managed encryption keys are one example, and organizations that store their data outside the US are another. The Anthropic account team can tell you which changes are open to yours.